**Q: Experienced .NET dev here. When did the Anthropic C# SDK get federated auth, and can the token exchange be aimed at a particular workspace?**

Both landed on 2026-05-05, but in two separate releases. Version 12.18.0 of the Anthropic C# SDK added Workload Identity Federation, interactive OAuth and auth profiles to the client, and it also added support for setting headers via env (the environment). Version 12.19.0, published the same day, allowed targeting a workspace for OIDC (OpenID Connect) federation token exchange.

Because the two releases share a date, go by the version number when you check your dependency. Version 12.18.0 introduced federation itself, while workspace targeting for the token exchange needs 12.19.0 or later.